An e-learning quiz platform has issued dozens of API keys to its internal services. The CTO asks which of them spend the most this month, and the on-call team wants a chart showing when traffic to Claude peaks. The developer has been sorting exported rows by hand.

The Usage and Cost Analytics API (beta) handles both jobs on the server. It can rank results by tokens, requests or cost, and rows come back largest first by default, so the heaviest consumers lead the list. Grouping by `api_key_id` applies only to Claude Console organizations.

For the chart, results can be split into daily, hourly or per-minute buckets, which suit dashboards and finance reports. Set `time_bucket_width` to `1d`, `1h` or `1m`, and add `order_by=time` to receive the rows one UTC bucket after another.